**Q: If I reset my sampling parameters to their defaults, will Claude Haiku 5.5 accept the request? I send `anthropic-version: 2026-10-21`.**

It won't. On API version `2026-10-21`, Claude Haiku 5.5 rejects sampling parameters whatever their value, so remove them from the request entirely. The general rule for this model is that non-default sampling values return a 400, and that API version extends the rejection to any value.

Two more carry-overs from Claude Haiku 4.5 code also return a 400 on Claude Haiku 5.5. One is `budget_tokens`, the manual thinking budget. The other is assistant prefill, where you write the opening of the assistant's reply yourself. Strip all three when migrating. For reasoning, Claude Haiku 5.5 uses adaptive thinking and the `effort` parameter.